**Self-test: allowed or denied by the EFS bucket policy?**

Each case below describes a customer-held Amazon S3 bucket created by the Enterprise Frontier Safeguards (EFS) CloudFormation template. RoleDigest is the 20-character value in that stack's role names. Decide the outcome before reading the answer.

**1. The account's administrator lists the bucket over a connection without TLS.**
Denied. `RequireTls` applies to every principal and refuses `s3:*` on the bucket and its objects when `aws:SecureTransport` is `"false"`.

**2. A role from a second EFS stack in the same account, with a different RoleDigest, reads an object.**
Denied. `OnlyThisStacksAnthropicRoles` refuses roles named `anthropic-efs-*` unless they are in this account and match `anthropic-efs-${RoleDigest}-*` for this stack. The same statement stops such roles in other accounts.

**3. A role has the right digest but sits under an IAM path, as in `role/ops/anthropic-efs-${RoleDigest}-read`.**
Denied. `NoAnthropicRoleUnderAPath` blocks any principal matching `role/*/anthropic-efs-*`.

**4. The S3 service delivers this bucket's inventory report to `safeguards-data/inventory/`.**
Allowed, under conditions. `S3DeliversInventoryReports` grants `s3.amazonaws.com` the action `s3:PutObject` on `inventory/*` and `safeguards-data/inventory/*` when `aws:SourceAccount` is the bucket's own account, `aws:SourceArn` is the bucket itself, and `s3:x-amz-acl` is `bucket-owner-full-control`.

**5. The S3 service delivers a different bucket's inventory report to `inventory/`.**
Not covered by that grant, because the source ARN is not this bucket.

**6. After the stack is deleted, case 1 is repeated.**
Still denied. `RetentionBucketPolicy` carries `DeletionPolicy: RetainExceptOnCreate` and `UpdateReplacePolicy: Retain`, so the policy outlives the stack.